A `PreToolUse` hook that returns `"allow"` can let an action skip classifier review in Claude Code's auto mode, the permission mode where a classifier model reviews actions instead of you. A mod you install can also approve an action. Most actions not settled by rules or auto-approval go to the classifier, but there are further exceptions: some tool calls that a mod makes, and, by default, some critical-path removals, don't go to it.